**Add credential** is an item in the **⋮** menu at the top of a connector's page in Claude Tag, for a connector already on the **Claude's connectors** tab. The credential it creates starts off everywhere. It turns on for a Slack channel only after an admin picks it in that channel's row under **Assign access**. If the channel isn't listed there, selecting **Add place** adds it.